Ordinary tool events in a session's event stream are where memory activity shows up for self-hosted Claude Managed Agents sandboxes (beta). When the agent reads or writes a memory, the operation is reported as a normal tool event. Store-side features are unchanged by self-hosting: memory versions, redaction, and viewing or editing memories in the Claude Console all work the way they do for cloud sessions.